**Before I add Anthropic's C# library to our solution, what's the minimum .NET it needs? I assumed it only supports the very newest release.**

The requirement is lower than that. The Anthropic SDK for C#, which provides access to the Claude API from C# applications, requires .NET Standard 2.0 or later. Check your project against that baseline, then install the SDK with `dotnet add package Anthropic`. This requirement describes the official SDK, meaning version 10 and above of the `Anthropic` NuGet package. Versions 3.X and below of that package were the tryAGI community-built SDK, a separate library that has since moved to `tryAGI.Anthropic`.